**Q: My manager handed me the last stage of our Enterprise Frontier Safeguards rollout on Claude Platform. What should I have settled before I open the setup prompts?**

Settle three questions before starting setup for Enterprise Frontier Safeguards (EFS), a beta program:

* **Will you accept the terms?** EFS and Enterprise Data Controls both require them. The data retention exemption doesn't, and eligible **Internal use** organizations get it either way.
* **How is each organization used?** Each one is internal use or customer use. Answer by real use, following the definitions in the EFS setup guide.
* **Which organizations will you link or create?** An organization must be linked to your company in the Verification Portal before it can use EFS.

Linking an organization, selecting **Customer use** and accepting the terms are all choices that you can't undo yourself.